**Questions and answers: "How Anthropic's sales team run their week with Cowork"**

*Is this a live event?*
Anthropic lists the webinar as on demand.

*Who leads it, and what do they show?*
The speakers are Brittney Tong, a Growth Account Executive, and Travis Bryant, Head of US Mid-Market GTM (go-to-market). Both belong to Anthropic's sales team, and they show a selection of the Claude Cowork workflows that are part of their weekly work.

*Does the webinar give a figure for scale?*
Yes. According to Anthropic, one workflow ran overnight and scored 4,000 accounts. The aim was to let AEs, or account executives, know where to focus.

*What do sales reps receive from that scoring routine?*
It ships an interactive dashboard, and reps do their prospecting from it.

*How does Claude come to know a team's accounts?*
Setup is one of the webinar's three learning topics. A team wires up connectors, context and skills in Claude Cowork. With those in place, Claude knows the accounts, along with the pipeline and the report formats that the team's leadership expects.

*What are the other two learning topics?*
One is a set of three workflows: account scoring, a daily prep stack and a Friday forecast. The other is how to stay in control of the work.